**Q: Our procedures get revised fairly often. How do we stop the agent and the written process from drifting apart?**

The agent playbook from Anthropic's forward deployed engineering team treats this as a two-way link between the agent and the SOP (standard operating procedure). When a procedure changes, update the agent's instructions at the same time, so the agent is not working from old and new guidance side by side. In the other direction, each decision that subject matter experts (SMEs) make during the build goes back into the SOP. The enterprise then ends up with sharper procedures for its people as well as for its agent.